The Polly plugin, as its Claude marketplace listing describes it, covers two halves of a team activity. First, users create it: polls, surveys, recurring standups, live Q&A, team check-ins and other interactive experiences. Afterwards they retrieve the results and analyze them. The listing states that both steps happen "without switching between tools", with the work taking place in Claude.